Nothing in Samir's settings changed, but after he updated Claude Code it stopped blocking Claude from reading the pages it had published on claude.ai. His file still contains the same line it always had, `"deny": ["WebFetch"]`.

The version accounts for it. Those pages are artifacts, which the Artifact tool publishes on claude.ai, and his rule is a bare `WebFetch` rule, the tool name without a `domain:` part. Before Claude Code v2.1.268, a bare deny rule blocked every artifact read, and a bare ask rule prompted before each one. From that version on, a bare deny or ask rule doesn't apply to Artifact tool reads.

To block the reads again, Samir adds a domain rule that covers `claude.ai`:

```json
{
  "permissions": {
    "deny": ["WebFetch", "WebFetch(domain:claude.ai)"]
  }
}
```